**Q: What's the overall workflow for getting public company financials out of SEC filings and into a model with Anthropic's 3-statement-model skill?**

The skill's SEC filings reference, part of the model-builder plugin in anthropics/financial-services, breaks the job into six steps. First, locate the filing. Second, identify the currency that the filing reports in. Third, navigate to the financial statements inside the 10-K or 10-Q. Fourth, map each filing line item to its model line item, such as Net sales to Revenue. Fifth, pull supporting detail for the schedules from the Notes to Financial Statements. Sixth, meet the historical data requirements, which call for a minimum of 3 years. The process applies when a model template specifically requires data from SEC filings.